So that a first draft is not taken for finished work, a label comes before the document text: "AI-ASSISTED DRAFT — REQUIRES STUDENT ANALYSIS AND ATTORNEY REVIEW". The lines beneath it call the draft a starting point rather than final work product. They also require that each inline [VERIFY] flag (an assertion to check) and each [FACT NEEDED] flag (a missing fact) be resolved before filing. This header begins the output format of `/legal-clinic:draft`, a law school clinic skill in Anthropic's claude-for-legal repository.